Every quarter Nadia has a reminder to replace, by hand, the key that her Claude apps gateway uses for Microsoft Foundry. The key sits in `auth.api_key` on the `foundry` upstream, the `gateway.yaml` entry that sends model requests to Microsoft Foundry. That setup works, but Foundry API keys are project-wide and don't rotate automatically.

The preferred authentication is `use_azure_ad: true`:

```yaml
upstreams:
  - provider: foundry
    resource: example-foundry
    auth: { use_azure_ad: true }
```

With this setting the gateway resolves credentials through `DefaultAzureCredential`. That covers Managed Identity on AKS, ACI or App Service, the Azure CLI, and environment credentials. Nadia's gateway runs on App Service, so she enables a managed identity on it, grants that identity the `Foundry User` or `Cognitive Services User` role on the Foundry resource, and removes the key from her configuration.